Hannah leads quality assurance at an online retailer whose code reviews, deployments and testing each follow several house-specific steps. She wants a Claude Code plugin to hold each whole procedure, with its checklists and scripts, in one place.

Workflow-based skill organization is the pattern for this, as set out in the component-patterns reference of the plugin-structure skill in Anthropic's plugin-dev plugin. Each skill covers a complete workflow:

```
skills/
├── code-review-workflow/
│   ├── SKILL.md
│   └── references/
│       ├── checklist.md
│       └── standards.md
├── deployment-workflow/
│   ├── SKILL.md
│   └── scripts/
│       ├── pre-deploy.sh
│       └── post-deploy.sh
└── testing-workflow/
    ├── SKILL.md
    └── examples/
        └── test-structure.md
```

The reference recommends it for multi-step processes, company-specific workflows and process automation. Hannah's procedures have multiple steps and are particular to her company, so she gives each one its own skill directory with a `SKILL.md` and places its supporting files beside it.